A month after his company moved Claude Desktop from Amazon Bedrock to Claude Enterprise, a systems administrator is tidying up. He plans to drop the migration key from the device policy and wipe the old app data to free disk space.

He should leave both alone. The key `importThirdPartyHistoryIntoOrgUUID` stays deployed, and so does the data of Claude (third-party), the name for the app as it ran on the cloud provider. **Settings > Privacy > Import**, where users add items that the migration left behind, needs the two together. This holds even for computers that have finished migrating with no gaps recorded.

Work travels in one direction only. Whatever a user does in Claude Enterprise stays in Claude Enterprise and doesn't show up in Claude (third-party).